Looking to hook a hiking-trail condition reporter up to Claude with its Idira identity, a developer is unsure which screen to open and which kind of provider to pick.

Idira Secure Workload Access (SWA) is added to Claude Workload Identity Federation as a Custom OIDC provider. The path in the Claude Console is:

1. Go to the Workload identity page at `platform.claude.com/keys/workload-identity`.
2. Click **Connect workload** to open the wizard.
3. Select **New provider**, then **Custom OIDC**.

The trail reporter needs a federation issuer, a federation rule and a service account, and the wizard creates these resources. The person running it must have permission to create service accounts, federation issuers and federation rules in the Claude Console.

At the end, the wizard shows a test snippet. The developer copies the IDs from it, since they go into the workload's environment variables.